**Seconds versus 5 to 15 minutes**

Roughly 5 to 15 minutes is the time to expect for Claude Code's deep cloud review, during which your session stays usable because the work happens in the background. That review is ultrareview, a research preview feature started with `/code-review ultra`. Feedback within seconds to a few minutes comes from the local review that runs in your session, which you start with plain `/code-review`.